**Self-hosted Claude Code sessions fail right after pickup**

A session that leaves the queue and fails at once has been picked up by a runner in your Claude Code self-hosted environment (public beta for Team and Enterprise plans), and its error message decides the next step. An error saying git was unable to authenticate points to the git credentials on that runner, so review those. To read the error in the first place, open the failed session in claude.ai/code.